Every new microservice at a grocery-delivery startup triggers the same ticket: someone with server access runs a command so the service gets an identity for the Claude API. The substitution-suggestion team would rather commit a resource alongside its other Kubernetes objects.

The command is `spire-server entry create`, and it produces a SPIRE registration entry, the mapping from a workload's runtime selectors to its SPIFFE ID. Workload Identity Federation with SPIRE needs such an entry for each workload that calls the Claude API.

If the cluster runs spire-controller-manager, entries can be declared with the `ClusterSPIFFEID` custom resource, with no direct call to `spire-server entry create`. The option depends on that controller being present in the cluster. Either way, the workload's SPIFFE ID is the value that the team uses in the `subject_prefix` of Anthropic's federation rule.